# Comparison: two ways a self-hosted session ends up without its memory stores

In Claude Managed Agents (beta on the Claude API), a self-hosted worker normally claims a work item and downloads each of the session's memory stores to that store's `mount_path` under `/mnt/memory/`. The session's system prompt tells the agent about those directories, for instance `/mnt/memory/user-preferences/` for a store named "User Preferences". Two misconfigurations interrupt this, with opposite results.

| | Memory support disabled | Secret missing |
| --- | --- | --- |
| Trigger | The sync interval option is set to its disable value | Memory support is enabled, and the work item has no `secret` (`Secret` in C# and Go) |
| Outcome for a session with stores | It runs without them | The work item fails |
| Remedy | Restore an interval | Forward the work item's secret to the worker |

**Disabled support.** On `EnvironmentWorker`, the disable value is `None` for Python's `memory_sync_interval`, `null` for TypeScript's `memorySyncIntervalMs`, and `-1` for Go's `MemorySyncInterval`. Such a worker downloads no stores and syncs none. The system prompt continues to describe the stores, so the agent is told about memory that was never placed in its sandbox. Reserve this setting for workers whose sessions attach no memory stores at all.

**Missing secret.** A worker with memory support on does not fall back to running without memory. When a session has stores attached and its work item arrives with no `secret`, the item fails. If your own code launches the worker, that code has to pass the secret along.

A session that proceeds without its stores therefore suggests checking the interval option, while a failed work item makes the secret one of the things to verify.